**What coordinate system is behind `input.coordinate` in my Python `left_click`, and what if it arrives empty?**

In the beta computer toolset of the Claude Python SDK, coordinates are pixel positions in the image your `screenshot` method returns. `input.coordinate` is `[x, y]`, or `None`, which means click at the cursor. `input.text` is a modifier to hold, such as `"shift"`.

```python
def screenshot(
    self, context: BetaToolsetCallContext, input: BetaComputerScreenshotInput
) -> BetaScreenshotResult:
    data = self.display.png_base64()
    return BetaScreenshotResult(data=data, media_type="image/png")

def left_click(
    self, context: BetaToolsetCallContext, input: BetaComputerLeftClickInput
) -> None:
    self.display.click(input.coordinate, input.text)
```

`self.display` is your own desktop wrapper, and `data` is a base64 PNG. The click method returns nothing, and Claude reads "Clicked."